While cleaning up a Claude Platform organization, an admin will meet one workspace that cannot be archived, deleted or given a different name. Nor is there a roster on it to add people to or remove them from, since access follows the organization role that each member holds. This is the default workspace, and every organization has one.